The support lead at a bicycle retailer has drafted several pages of guidance on how Claude should answer in the team's Slack channel. The colleague who maintains their infrastructure code asks how much of it will fit.

In the Anthropic Terraform provider (public beta), a Slack channel set up for Claude Tag is managed by `anthropic_beta_claude_tag_slack_channel`. Its string attribute `settings.instructions` holds instructions for Claude of up to 8,192 characters. The count is taken after leading and trailing white space is trimmed, so stray blank lines at either end do not use up the limit. A longer draft has to be cut to that length.

```terraform
settings = {
  enabled      = true
  instructions = "Keep replies short."
}
```

Null or blank text clears the instructions. Leaving the attribute out also clears them, so that they are inherited, and the cleared text cannot be restored.